A developer at an online shop wants the container behind her Claude agent to talk to one inventory API. With the Anthropic Terraform provider (public beta), she names its domain in `config.cloud.networking.limited.allowed_hosts` on the `anthropic_beta_environment` resource. The attribute is a list of strings that specifies the domains the container can reach.

```terraform
config = {
  cloud = {
    networking = {
      limited = {
        allowed_hosts = ["api.example.com"]
      }
    }
  }
}
```

The host `api.example.com` is a sample value that she replaces with her own domain. Months later, a teammate deletes the `allowed_hosts` line, expecting the access to go away. It does not: when the attribute is removed from the configuration, the list keeps its current value.